**"Sync regularly" with Claude's GitHub integration**

"Sync regularly" is a recommended habit for a GitHub repository that has been added to a Claude project, a workspace where a set of chats share the same background documents. It means refreshing the GitHub sync periodically. Two moments matter most: before you start a new analysis, and after major changes to the repository. To refresh, select **Sync now** on the repository in your project knowledge, which fetches the latest changes.